**Where does a confirmation step go in the Go tool runner?**

*New to this. My Go app lets Claude send emails through the SDK's automatic tool loop, and I want a person to say yes first. Where do I put that?*

Put it inside the tool's handler, the Go function that runs when Claude calls the tool. The Claude API Go SDK's beta tool runner, `BetaToolRunner`, always executes requested tools, so your outer loop can't refuse them. An approval gate, meaning a check that either permits the action or returns an error, has to come before the code that does the work:

```go
if !approved(input.To) {
    return anthropic.BetaToolResultBlockParamContentUnion{}, fmt.Errorf("denied by the user: %s", input.To)
}
if err := sendEmail(input.To); err != nil {
    return anthropic.BetaToolResultBlockParamContentUnion{}, err
}
```

Here `approved` and `sendEmail` are your own functions. A refusal returns early, so `sendEmail` is never reached.